**SEP-3415: event payloads are untrusted**

SEP-3415 defines the Events extension for the Model Context Protocol (MCP). It is a Final proposal on the Extensions Track, created 2026-10-05, and it lets a client subscribe to occurrences in upstream systems. One of its firm requirements is that event payloads MUST be treated with the same caution as tool results. Payloads originate in external systems, so they may hold prompt injection attempts, malformed or malicious data, or PII that should not be forwarded or logged. An email subject line containing "ignore all previous instructions" is its example of injection.